**What to keep out of a skill folder**

Writing a credential directly into a script, or leaving sensitive data in a reference file, is a mistake when building a custom skill for Claude. Credentials such as API keys should never be hardcoded in a skill, and the skill's files should be free of sensitive data. The Claude Cookbook notebook "Building Custom Skills for Claude" files these two rules under its security considerations, with the labels API Keys and Data Privacy.